Lucía's job dashboard needs to record a session ID as soon as a pre-started Claude Code process takes on a task, and flag the job if that handoff goes wrong. She uses `SpareProcess`, the alpha handle from `prewarm()` in Claude's TypeScript Agent SDK (v0.3.282 or later).

After she calls `claim()`, the spare's `claimed` promise gives her the answer. Once Claude Code accepts the claim, it resolves with `{ cwd, sessionId, parkedMs?, sdkMcpSettled }`, where `parkedMs` is optional.

```typescript
try {
  const { cwd, sessionId } = await spare.claimed;
  console.log(`session ${sessionId} running in ${cwd}`);
} catch (err) {
  console.error("claim problem", err);
}
```

The promise rejects when Claude Code refuses the claim, when the process exited or was closed first, and when the session is running without the `model` or `maxThinkingTokens` she asked for. That last rejection has a message starting with `option_not_applied`.